A macOS dialog saying "Terminal wants to control Messages" appears on the first outbound reply from Anthropic's iMessage plugin for Claude Code. It is an Automation permission prompt and must be accepted with OK. In the plugin's quick setup, the user meets it after texting themselves from any device. That message gets to the assistant right away, since self-chat always skips the access-control gate that other senders face.